`generate_prompt_with_self_improvement(query, max_attempts=3)` runs the retry loop in the Claude Cookbook's Text to SQL guide (September 23, 2024). On the first attempt, the Python function uses the guide's Retrieval Augmented Generation prompt from `generate_prompt_with_rag`. Every later attempt sends Claude the error message (`feedback`) and the SQL that failed (`sql`), with instructions on how to format the fix.

```python
if attempt == 0:
    prompt = generate_prompt_with_rag(query)
else:
    prompt = f"""
    The previous SQL query resulted in this error: {feedback}
    Analyze the error and provide an improved SQL query.
    Original query: {sql}
    Explain your changes in <thought_process> tags and provide the corrected SQL in <sql> tags.
    """
```